# Four results that mislead during eval-driven iteration

Iterating on a Claude-powered app against a fixed eval (the `/claude-api hillclimb` loop) splits cases into two sets. An analyzer reads the *train* cases to propose changes, and the *test* cases measure the real outcome. Several patterns in a round's scores invite the wrong conclusion.

The first is a train gain with no matching test gain. The change has been fitted to the particular cases that the analyzer saw, so it is reverted and the next round approaches the problem differently. A round that loses ground on train as well is undone before the next round begins, so that nothing gets built on top of it.

The second is the mirror image, with train falling while test rises. When each case has been repeated only a few times (a low rep count), this counts as noise. The change survives only if a second run shows the same pattern. Rounds that simply tie are settled in favor of the later one.

The third involves the engagement rate, meaning how often the mechanism being tuned actually fired. If the score shifts while that rate stays put, noise or a harness artifact is the probable explanation, and it needs to be tracked down before a further change is added.

The fourth arises when a model acts as the grader. A leap larger than the change could reasonably account for is grounds for suspicion first. Until someone looks, a gamed LLM judge and a real breakthrough are indistinguishable. The check is manual: read a handful of outputs, show them to the user, and confirm that the judge isn't rewarding some surface pattern that the change happened to introduce.